**Does every question on the worksheet get a sentence starter, or only some?**

Only some, and the choice is task by task. Under the `k12-lesson-plan-creation` skill in anthropics/k12-teacher-skills, Claude places each sentence support (a starter or fill-in frame printed where students write) on the specific task whose writing move is hardest. That includes the explain-why prompt beside a math equation. One bank of starters copied across problems is never allowed.

K-2 students and multilingual learners receive more: a support on every task that asks for composed sentences. Tasks answered with only a number, a single word, or a drawing need no support at all.